Structured extraction jobs, pipelines that need predictability, and API integrations with carefully tuned prompts all benefit from a model that does precisely what it was told. Claude Sonnet 5 generally performs better in such settings because it neither guesses at unstated requests nor quietly carries a rule from one item over to the next. This trait, its more literal instruction following, is especially pronounced when the effort parameter is set to a lower level.